The email that follows a daily risk detection check in self-hosted Claude Managed Agents isn't a full list of flagged agent sessions. It depends on email being set up, it leaves out sessions that an administrator dismissed, and it covers only one of two risk levels. Sessions rated **Medium risk** carry a flag without triggering mail. The level that gets both a flag and a place in the email is **High risk**.